To remember which automation changed what, a ski resort's developer keeps a hand-rolled log that each plugin script appends to. Scripts that crash midway leave gaps.

Claude Enterprise already keeps this record. Writes made through the Plugins API land on the organization's Compliance API Activity Feed, a queryable list of events. Each write is attributed to the API key that sent it, shown as an `api_actor` with the key's `apikey_` ID. That actor also appears in `created_by` on any plugin or version the key creates, so matching the ID links a feed entry to the object it produced.

One behavior affects reconciliation: a write that changes no field or setting records nothing. If a script reapplies an installation setting that already has the same value, the feed shows no event for that call.